When the people in your organization do their work in claude.ai and want Claude to use a Model Context Protocol (MCP) server that lives on your private network, start by contacting your Anthropic account team. That team is the route to access for the Claude Enterprise version of MCP tunnels, the feature that connects Claude to private MCP servers.